`initial_events` on a Claude Managed Agents session create request is validated on an all-or-nothing basis. The array holds the events to send at creation, and a failure in any one of them rejects the whole request. No session is created in that case. For example, a list of three valid `user.message` events plus one invalid event produces an error, not a session holding the three good messages.